**HIPAA restrictions remain after switching organizations**

A developer who moves from a Claude Enterprise organization with the HIPAA configuration to a different organization may notice that Claude Code still enforces the same restrictions. That is expected: Claude Code holds on to its HIPAA status for as long as it keeps running, and a restart is what ends it. Changing organizations with the `/login` command is not enough to lift the restrictions.